Tunde is preparing a live demo for a meetup and wants his Terraform output short enough to fit on one slide. His organization has a long list of accounts for automated systems, and he needs only a handful on screen.

With the Anthropic Terraform provider (public beta), the `anthropic_service_accounts` data source accepts an optional Number argument, `max_items`, which sets the maximum number of items to fetch. To stop at five, he writes:

```hcl
data "anthropic_service_accounts" "demo" {
  max_items = 5
}
```

The fetched service accounts appear in the read-only `items` list, which now holds five entries at most.

One value could surprise him: 0 does not mean "fetch nothing". When `max_items` is unset or 0, all items are fetched. After the demo, Tunde can restore the full listing by deleting the line or by changing it to `max_items = 0`.